Looking at a custom tool's entry in `tools` won't reveal whether its calls on the Claude Messages API get their results later. That is visible only in the conversation, in the way the application replied to the call. A reply that leaves the call open sets `status` to `"running"` on the `tool_result` block, and this is what makes it an async call:

```json
{ "type": "tool_result", "tool_use_id": "toolu_01", "content": "Started job 12. The tests are still running.", "status": "running" }
```

The definition stays exactly as it was.